**Lab exercise: grow a Claude Managed Agents session setup from one repository to two (Ruby SDK)**

*Starting point.* You have an `Anthropic::Client` in `client`, plus an `agent`, an `environment` and a `vault` created during setup. The vault, which stores credentials for MCP servers, already holds the GitHub MCP credential. Every call uses the `client.beta` namespace.

*Step 1: describe the repositories.* A repository is one kind of session resource. Begin with the frontend entry alone, then add the backend. Each entry needs its own `url`, `mount_path` and `authorization_token`, even when both use the same token value.

```ruby
resources = [
  {
    type: "github_repository",
    url: "https://github.com/org/frontend",
    mount_path: "/workspace/frontend",
    authorization_token: "ghp_your_github_token"
  },
  {
    type: "github_repository",
    url: "https://github.com/org/backend",
    mount_path: "/workspace/backend",
    authorization_token: "ghp_your_github_token"
  }
]
```

*Step 2: open the session.* The call has the same shape for one repository or several. The vault is attached through `vault_ids`, while the repository tokens ride on the resource entries.

```ruby
session = client.beta.sessions.create(
  agent: agent.id,
  environment_id: environment.id,
  async_tools: {type: "enabled"},
  vault_ids: [vault.id],
  resources: resources
)
```

*Step 3: swap a token on the existing session.* Call `client.beta.sessions.resources.list(session.id)` to obtain resource IDs from `data`. With a single repository, `listed.data.first.id` is enough. With two, choose the ID of the repository you mean and store it in `repo_resource_id`. Then run:

```ruby
client.beta.sessions.resources.update(
  repo_resource_id,
  session_id: session.id,
  authorization_token: "ghp_your_new_github_token"
)
```

*Check your understanding.* If both repositories need the new token, the update is made once per resource ID, because each entry holds its own `authorization_token`.